**Q: If I tell Claude that the last required consent came in, does the corporate-legal integration-management skill change only that one entry? I'd hope it also notices that the whole obligation is finished.**

The skill is written to catch that. For a manual update in Mode 4, the integration-management skill in Anthropic's corporate-legal plugin tells Claude to do three things: update the relevant tracker entry, recalculate any downstream status, and show what changed. The skill's own example of a downstream recalculation matches your case. Once all tier 1 consents are obtained, Claude is to flag the purchase agreement obligation as met. Tier 1 covers the contracts named in the purchase agreement's Required Consents schedule.